**The "GraphQL Security" example category**

"GraphQL Security" is the technology-specific example of a custom category shown in the Claude Code Security Reviewer Action's documentation. A custom category is an extra group of vulnerabilities added to the action's security audit. This one checks for query depth attacks allowing unbounded recursion, field-level authorization bypass, and introspection data leakage in production.

```
**GraphQL Security:**
- Query depth attacks allowing unbounded recursion
- Field-level authorization bypass
- Introspection data leakage in production
```